Claude connectors link outside apps to Claude, and Anthropic says the user stays in control of the actions Claude takes through them. Claude suggests connectors and makes recommendations. Before it books or purchases something on the user's behalf, however, it is designed to check with the user first. Anthropic described this design in its April 23, 2026 announcement of connectors for everyday life.